**Q: I assume `items.sources.instructions` points to a single level, the same way `items.sources.model` does. Correct?**

A: No. In the Anthropic Terraform provider's `anthropic_beta_claude_tag_slack_channels` data source, `sources` records which settings level (the channel or the workspace, for example) a setting comes from, and `instructions` is the one member typed as an Attributes List. The other five members are plain Attributes. Instructions for Claude add up across levels, so several levels can contribute at once. The list names every settings level that contributes text to `instructions`, broadest first, in the order their text is joined. When no level contributes any text, the list is empty.